**`forceLoginOrgUUID` in Claude Desktop**

`forceLoginOrgUUID` is a Claude Desktop key that administrators set to their Claude organization's ID in a machine-level managed profile. With the key in place, the app ignores any inference provider that a user sets up in the app, and standard Claude Desktop sign-in is limited to that organization. Administrators go on managing settings in the Enterprise Admin Console. Devices need Claude Desktop 2.37337.0 or later, since earlier versions ignore the admin console when this key is set.